Because the Meeting SDK JWT (JSON Web Token) that a backend issues to a Zoom Electron app is short-lived, an integration has to account for its expiry. The stated way to handle this is to refresh the token on expiry windows. That instruction is a guardrail of the authentication pattern for the Meeting SDK on Electron, published in the partner-built Zoom plugin within Anthropic's knowledge-work-plugins repository.